# Decision guide: fix it locally, wait, or go around it

When Claude Code declines a command or ignores part of your setup, the message tells you which response fits.

**Update when the build is too old.** If `claude plugin eval` or `claude plugin eval init` exits 1 with `` `plugin eval` is currently in early access``, your build predates v2.1.269, where the command first became generally available. Run these, then retry in a fresh session:

```bash
claude --version
claude update
```

**Clean up when a registered entry is ignored.** A plugin marketplace registered under another spelling of a reserved name, such as `claude.code.plugins` for `claude-code-plugins`, stops loading. `/plugin`, `claude plugin install` and `claude plugin update` warn that its `known_marketplaces.json` entry is ignored. Run the `claude plugin marketplace remove` command that the warning gives, or delete the entry from `~/.claude/plugins/known_marketplaces.json`.

**Wait when Anthropic has switched the command off.** An exit code of 1 with `` `plugin eval` is currently unavailable`` means the command is off server-side. No local change restores it. If your build is current, run `claude update` again and try later.

**Use another route when policy blocks feedback.** If your organization's policy doesn't allow product feedback from Claude Code, `/feedback`, `/bug` and `/share` all reply that the command you typed "is disabled by your organization's policy", sometimes with that sentence alone. You can still report a bug at https://github.com/anthropics/claude-code/issues. Those issues are public, so omit code, transcripts and other confidential material.